# Checklist before taking the advisor out of `tools`

The Claude advisor tool (beta, type `advisor_20260301`) lets an executor model get guidance from an advisor model during a Messages API request. It has no built-in cap for a whole conversation, so applications that want one tally advisor calls client-side and remove the tool when the tally reaches their ceiling. Work through this list before sending the first request without it.

- [ ] **Every advisor call has finished.** Removal works only when no call is pending, meaning no advisor `server_tool_use` block lacks its `advisor_tool_result`.
- [ ] **The `advisor-tool-2026-03-01` header is still on the request.** The API needs it to accept advisor result blocks in the history. It does nothing for thinking blocks.
- [ ] **Earlier `advisor_tool_result` blocks need no cleanup.** The API accepts and keeps them. The model simply cannot call the advisor in this request.
- [ ] **You know whether the history holds thinking blocks.** Removing the tool is an edit to `tools`, and such an edit invalidates the thinking blocks already there. If the executor model runs the prefix check, the request can get a 400 error.
- [ ] **If it does, `thinking.block_binding.prefix_mismatch_behavior` is `"drop_block"`.** The API then drops those thinking blocks and the conversation can continue.
- [ ] **That setting stays on.** It is required on this request and on every later one in the conversation.
- [ ] **The second beta header is present.** The `"drop_block"` setting is in beta and requires `thinking-binding-controls-2026-08-01`.

The last four items apply equally when the tool stays but its `model`, `max_uses`, `max_tokens` or `caching` value changes, since each of those is also an edit to `tools`.